**A firewall list that needs another look**

Nadia maintains the outbound firewall rules for her company's third-party (3P) deployment of Claude Desktop. Her configuration disables automatic updates and optional telemetry, so `claude.ai` was never on her allowlist.

Claude Desktop v2.7032.0 (2026-09-22) changed where performance timing telemetry goes. This data is part of essential telemetry, and it was rerouted to `claude.ai` first instead of straight to Datadog. Essential telemetry therefore also needs `claude.ai`.

Most configurations already have that host on their network requirements list, under auto-updates or nonessential telemetry. Nadia's is the exception: a configuration that sets `updateViaUpdatesHost` or `disableAutoUpdates` together with `disableNonessentialTelemetry` now lists `claude.ai` under essential telemetry. She should allow that host and keep Datadog's intake hosts too, since they stay on the list as the fallback route.